A brand's visibility against competitors on social media can be measured as its own mentions divided by total category mentions, known as social share of voice. A video's hook is tested by views over impressions (video view rate), and its quality and length fit by completed views over total views (video completion rate). Net new followers over total followers in a period gives follower growth rate. Anthropic's knowledge-work-plugins repository lists these definitions in the marketing plugin's performance-report skill.